**How to Create and Delete Zoom Meetings in Bulk**

These steps draw on the meeting-automation guide of the partner-built Zoom plugin for Claude, which lives in the anthropics/knowledge-work-plugins repository and works through the Zoom REST API.

1. **Count the writes first.** The guide puts the limit for creating or updating meetings at 100 per user per day. A job that needs 150 new meetings for one user is above that figure for a single day.

2. **Build a limiter.** The guide uses the JavaScript `bottleneck` library with `minTime: 100`, which caps traffic at 10 requests per second, and `maxConcurrent: 5`.

3. **Wrap the creation function.** Handing a function to `limiter.wrap` yields a rate-limited counterpart. In the guide's example, the function being wrapped is a meeting-creation call named `createMeeting`:

```javascript
const Bottleneck = require('bottleneck');

const limiter = new Bottleneck({
  minTime: 100,
  maxConcurrent: 5
});

const createMeetingLimited = limiter.wrap(createMeeting);
```

4. **Call the wrapped version.** Meetings created through `createMeetingLimited` pass through the limiter.

5. **Delete meetings that are no longer needed.** Removal is an HTTP DELETE to `https://api.zoom.us/v2/meetings/{meetingId}`, authenticated with an `Authorization: Bearer {accessToken}` header:

```javascript
async function deleteMeeting(meetingId, notifyHosts = true) {
  await axios.delete(
    `https://api.zoom.us/v2/meetings/${meetingId}?schedule_for_reminder=${notifyHosts}`,
    { headers: { 'Authorization': `Bearer ${accessToken}` }}
  );
}
```

6. **Choose the `notifyHosts` value.** The function places this flag in the `schedule_for_reminder` query parameter. Its default in the example is true, so `deleteMeeting(meetingId)` sends `schedule_for_reminder=true`, while `deleteMeeting(meetingId, false)` sends `schedule_for_reminder=false`.